When Claude Duet itself is the problem, describing what happened in the chat is the way to report it, because Claude Duet forwards that report to Anthropic's team. When the question is about a charge or about the account in Shop Pay, Shopify's wallet, the place to ask is Shop support. Refunds, returns, and order problems go to the store instead. This applies to US Pro and Max subscribers using the Claude Duet research preview.